Everyone tells Fatima that she is good at bookkeeping, so she is majoring in accounting. She dreads most of her assignments and cannot say why, and reading more job descriptions has not helped.

What she lacks is self-knowledge, which the self-reflection stage in Claude Academy's "AI in career planning" lesson (AI Fluency for Students course) is built to draw out. The roles reverse in this stage: the student has Claude or another AI ask the questions. Those questions explore what energizes versus drains her in current activities, and which trade-offs she is willing to make, such as salary vs. flexibility or stability vs. growth. They also cover her values and how different careers might align with them, her definition of success beyond job titles, and the skills she genuinely enjoys using versus just happens to have.

Fatima can ask Claude to question her on these topics, starting with that last one.